# Design note: routing between Claude Haiku 5.5 and larger models

**Context.** Our Claude API router starts conversations on Claude Haiku 5.5 and escalates hard turns. We want to know which hops preserve earlier `thinking` blocks. A model can use a replayed block only if it reads blocks from the model that wrote it. Otherwise the API leaves the block out of that request.

**Escalation keeps reasoning on six targets.** Blocks written by Claude Haiku 5.5 are readable by Claude Opus 5.5, Claude Sonnet 5.5, Claude Fable 5.2, Claude Mythos 5.2, Claude Opus 5.6 and Claude Sonnet 5.6. No other model reads them. Claude Fable 5.1 is absent from that list, so escalating there loses the Haiku reasoning for that request.

**Returning to Claude Haiku 5.5 is lossy for most large models.** It reads Claude Sonnet 5, Claude Opus 4.8, Claude Haiku 4.5 and earlier models. It does not read Claude Opus 5, Claude Opus 5.5, Claude Sonnet 5.5, or any Claude Fable or Claude Mythos model. Blocks from Claude Opus 5.6 and Claude Sonnet 5.6 are unreadable to it as well.

**Lossy hops do not fail.** A move onto Claude Haiku 5.5 from an Opus 5-series model, Claude Sonnet 5.5, or a Fable or Mythos model returns 200 whether `prefix_mismatch_behavior` is `"error"` or `"drop_block"`. The unreadable blocks are reported, when the beta header is on, with reason `model_binding_mismatch`. The same happens when leaving Claude Haiku 5.5 for a model outside its six readers.

**Decision.** Escalate to one of the six readers. Among the 5.6 models, whose behavior is documented but not yet directly observed, both read Claude Haiku 5.5, and the only move away from either that keeps its reasoning is Claude Sonnet 5.6 to Claude Opus 5.6.